In its fast decision tree, the Zoom plugin's Video SDK Unity runbook has a branch for media that does not progress: "Media state stuck -> listener binding/order issue or permission/device problem." Its lifecycle order places listener registration in the first step, together with initializing the SDK client/context. The runbook is part of the partner-built Zoom plugin in Anthropic's knowledge-work-plugins GitHub repository.